For the widest choice of models that take a reasoning token budget, count the entries per platform. Claude Platform on AWS has four, made up of two deprecated models (Claude Sonnet 4.6, Claude Opus 4.6) and two available ones (Claude Haiku 4.5, Claude Opus 4.5). One platform keeps those four at the same statuses and includes Claude Mythos Preview as available too. That platform is the Claude API, where extended thinking (`thinking.type: "enabled"` with `budget_tokens`) is sent through the Messages API.